Jamf's self-evaluation skill is a Claude Cowork skill that the company's engineering team built from its performance review spreadsheet. The spreadsheet covers seven areas across levels from Associate to Principal, and some competencies do not apply to certain roles. The skill turns it into a guided conversation. It begins by asking for the engineer's name, level and role type, and then it builds a personalized checklist of the competencies to cover. Nick Benyo, a Software Engineer at Jamf, described the skill in a customer Q&A with Anthropic.